**Why an MCP email event omits the message body**

Logs, queues and buffers all handle event data in transit, so anything placed in an event can be exposed there, and extra text gives injection attempts more room. An MCP server reporting new email therefore sends the sender, subject and message ID, which suffice for triage, and holds back the full body. A client that wants the body calls a tool to retrieve it. This SHOULD-level guidance for servers is called payload minimality, and it appears in SEP-3415 (created 2026-10-05), the Model Context Protocol's Events extension.